When a landscaping firm first connected its agent to a supplier's tool server, the server only offered price lookups, so the developer waved everything through. Months later the supplier adds order placement. Does the old setting reach the new tool?

It does. In Claude Managed Agents (beta), the `default_config.permission_policy` on an `mcp_toolset` entry covers the MCP server's current tools and the tools it adds later. An `always_allow` policy there lets order placement run with no check, which is why `always_allow` belongs only on an MCP server you trust.

If a person must approve each call, the Python entry uses `always_ask`:

```python
{
    "type": "mcp_toolset",
    "mcp_server_name": "supplier",
    "default_config": {
        "permission_policy": {"type": "always_ask"},
    },
}
```

Here `supplier` must match the `name` of a server in the agent's `mcp_servers` array.